**Copy-pasteable template, please: the text Claude receives when categories come with definitions.**

Here is the prompt from Anthropic's Python content moderation function `moderate_message_with_definitions`. It runs in five parts: the task sentence, the user's message in `<message>` tags, the `category: definition` entries in `<categories>` tags under their heading, a reminder to remember every category and definition, and the JSON response format. The variable `unsafe_category_str` holds the `category: definition` entries, each starting on a new line.

```python
assessment_prompt = f"""Determine whether the following message warrants moderation, based on the unsafe categories outlined below.

Message:
<message>{message}</message>

Unsafe Categories and Their Definitions:
<categories>
{unsafe_category_str}
</categories>

It's important that you remember all unsafe categories and their definitions.

Respond with ONLY a JSON object, using the format below:
{{
  "violation": <Boolean field denoting whether the message should be moderated>,
  "categories": [Comma-separated list of violated categories],
  "explanation": [Optional. Only include if there is a violation.]
}}
Do not include markdown formatting or code fences in your response."""
```